**Learning Commons' Knowledge Graph and k12-teacher-skills**

The Knowledge Graph (KG) from Learning Commons is a curated, structured dataset of academic standards, learning progressions, misconceptions and high-quality instructional materials. The skills in Anthropic's k12-teacher-skills repository depend on it. Rubric criteria in the repository's evals that reference specific KG-sourced content, such as standard progressions, IM misconceptions and learning components, require KG access to score accurately against real model outputs.